**Asking for customer billing where it isn't offered**

You may find that the part of the Claude API your product depends on can't charge a linked customer. Two such cases are named explicitly: Claude Managed Agents and Message Batches. The way to ask for another endpoint is to get in touch with Anthropic support. In the meantime, the requests go out as ones that your organization pays for, if it's allowed to pay for its own. The restriction comes from Linked billing, the beta Claude Platform OAuth feature through which customers fund usage in your product from their own Claude organization.